**What does an `oauth_exchange` credentials block look like? Self-hosted Claude Managed Agents, short-lived gateway tokens.**

With `inference.provider` set to `gateway`, put this `credentials` block in the server's settings file in place of the one you have:

```yaml
inference:
  credentials:
    supplier: oauth_exchange
    assertion:
      url: "https://app.example.com/assertion"
      auth: { type: mtls, cert_file: /etc/callback/client.pem, key_file: /etc/callback/client.key }
    exchange:
      token_url: "https://login.example.com/oauth2/token"
      grant_type: "urn:ietf:params:oauth:grant-type:jwt-bearer"
```

The `assertion` part describes the HTTP callback you build, which returns a signed statement, usually a JWT. Its `url` is the callback's address, and `auth` here authenticates the server with a client certificate. The `exchange` part names your OAuth token endpoint, where the server trades the assertion for the access token that goes to the model gateway. Restart your servers after the edit.